**Writing representative scenarios into an agent body**

To show a Claude Code plugin agent the situations it handles, an author writes two to four bullets, each pairing a short bold name with a third-person account of the situation and the agent's response. One such bullet from Anthropic's plugin-dev plugin reads:

```markdown
- **User-requested review.** The user asks for a review of recent changes (any phrasing). Run a review of the unstaged diff.
```

The triggering guide of that plugin's agent-development skill places bullets like this under the body heading `## When to invoke`.